**Architecture decision record: geography for a Claude Mythos Preview research agent**

**Context.** We are building a literature-summarizing agent with Claude Managed Agents and Claude Mythos Preview. We want to state explicitly where its model inference runs. Claude Platform calls this the inference geo, and the values are `"us"` and `"global"`.

**Decision 1: build on the first-party Claude API.** Its data residency list has 18 models, and that list is the same for Managed Agents as for the Messages API. Claude Mythos Preview is on it. Neither Claude Platform on AWS nor Claude Models on Google Cloud (Anthropic managed) lists that model for data residency.

**Decision 2: pin the value on the agent.** We set `inference_geo` to `"global"` in the agent's model configuration. We considered leaving it unset. An unpinned agent follows the workspace's default inference geo on each request, so its geography would depend on a Console setting shared with other projects in the workspace.

**Decision 3: handle exceptions per session.** When one run should use `"us"`, we pass `inference_geo` as an override while creating that session. Session creation is the point at which the override is supplied, and it spares us a second agent that differs in one field.

**Decision 4: review spend by geography.** We will use the Usage and Cost Analytics API, which tracks usage and costs by inference geo.

**Consequences.** Global routing is billed at standard pricing. If we ever change the agent's pin to `"us"`, model requests in its sessions will be priced at 1.1x the standard rate.